**Agents and hooks in a Claude plugin**

Agents and hooks are plugin components that only some Claude apps load. Cowork loads them, and so does Claude Code. Chat ignores both and shows no error when it does. There is one exception: a conversation with the unified Claude experience, which combines chat and Cowork, is not subject to chat's rule of ignoring them. An author whose users work mainly in ordinary chat shouldn't make the plugin depend on agents or hooks.